The `limit` query parameter belongs to the Claude API's beta List Dreams endpoint, `GET /v1/dreams`. It is an optional number that caps how many dreams come back in a response. Accepted values run from 1 to 100, and when the parameter is absent the endpoint uses 20.

```
GET /v1/dreams?limit=50
```